**What counts as a real reason to split one agent into several?**

Anthropic puts this first among the three checks that close "Building multi-agent systems: When and how to use them": a genuine constraint has to exist, and it has to be one that a multi-agent design solves. The article's examples are context limits, parallelization opportunities and a need for specialization. These match the three situations where Anthropic reports that multiple agents consistently beat a single agent: when context pollution degrades performance, when tasks can run in parallel, and when specialization improves tool selection or task focus. Outside those situations, Anthropic says, coordination costs typically exceed the benefits. Researching "market trends in Asia" and "market trends in Europe" is one of its parallel cases, since the two paths share no context.